The "Read and Write Apple Notes" extension lets Claude save content directly to Apple Notes, with no downloading or manual copying. Setup has two steps. First, install the Claude desktop app on a Mac, since the extension runs there. Second, open Settings > Connectors > Browse connectors > Desktop extensions and connect the extension. Claude can then write content such as an exercise routine straight into the Notes app.